Finding the properties that meet a set of criteria, learning who owns them, seeing what lies nearby and counting how many exist in an area are all questions about places. Another common request is a list in which every row has been filled in with researched contacts or other details. MAIA, a geospatial research engine covering the United States, says in its listing on claude.com that it handles each of these requests.